**Q: I run a tiny startup and keep hearing about the founder track at Anthropic's Extended day in Tokyo. What were those talks meant to cover?**

The Founder stage at Code with Claude: Extended Tokyo, scheduled for 11 June 2026, was billed as a chance to sit in with founders and technical leaders from startups built on Claude. They were to walk through the bets they made, the road from prototype to first revenue, and the judgement calls they had made. Anthropic framed the track with this claim: "When anyone can build, the founder's edge is knowing what to build and sticking with it."